**`organization_ids[]` filter**

`organization_ids[]` is a Claude Compliance API filter that narrows results by organization. It is available on Activity Feed queries, on retrieval of chats and messages, and on the remote session list. The filter accepts either identifier form: the `uuid` returned by List organizations or the `org_`-prefixed ID. The local session list is the exception among these listings, since it offers no organization filter.